Limited networking with MCP servers allowed is how the quick start for the commerce-agents shopping agent on Anthropic's Managed Agents configures its environment, whose config type is `"type": "cloud"`. The networking value names the business's host:

```json
{"type": "limited", "allow_mcp_servers": true, "allowed_hosts": ["<YOUR_HOST>"]}
```

Among the headers sent with the request are `x-api-key`, `anthropic-version: 2023-06-01` and `anthropic-beta: managed-agents-2026-04-01`. The config is posted to `https://api.anthropic.com/v1/environments`.